To learn how many input tokens a set of messages amounts to for a model such as `claude-opus-5-6`, a C# program can ask the Claude API to count them. Build a `MessageCountTokensParams` with the model and messages, pass it to `client.Messages.CountTokens`, and read `InputTokens` from the `MessageTokensCount` that comes back.

```csharp
var countParams = new MessageCountTokensParams {
    Model = "claude-opus-5-6",
    Messages = [new UserMessageParam { Content = "Hello" }],
};
MessageTokensCount result = await client.Messages.CountTokens(countParams);
long tokens = result.InputTokens;
```